A new Confluence page cannot reuse a title that already exists in the same space, because titles are unique per space. The space and the parent page are identified by numeric strings in the `spaceId` and `parentId` fields, and the page starts as either `current` or `draft`. Its content goes in `body` as a `representation` and a `value`. Anthropic's confluence-api skill (claude-tag-plugins) gives the v2 endpoint for this as:

```
POST /api/v2/pages
{"spaceId","status":"current"|"draft","title","parentId","body":{"representation","value"}}
```